**Tutorial: a first call to Claude Mythos 5.2 on Microsoft Foundry from Python**

This tutorial assumes that you have access to Claude Mythos 5.2, which has limited availability on Microsoft Foundry like Claude Mythos 5.1 and Claude Mythos 5. All three are Hosted on Anthropic only, as are Claude Fable 5.2, Fable 5.1, and Fable 5. Claude Mythos Preview is separate: it is a research preview for invited customers.

**Step 1: turn on Entra ID.** Mythos models are called with Microsoft Entra ID tokens. Enable Entra ID authentication on your Foundry resource before anything else. Access is then managed with Azure role-based access control (RBAC) and your organization's identity management.

**Step 2: build the client.** In Anthropic's Python SDK, `AnthropicFoundry` takes a token provider through `azure_ad_token_provider`, and the call below passes no API key.

```python
from anthropic import AnthropicFoundry
from azure.identity import DefaultAzureCredential, get_bearer_token_provider

provider = get_bearer_token_provider(
    DefaultAzureCredential(), "https://ai.azure.com/.default"
)

client = AnthropicFoundry(
    resource="example-resource",
    azure_ad_token_provider=provider,
)

message = client.messages.create(
    model="claude-mythos-5-2",
    max_tokens=1024,
    messages=[{"role": "user", "content": "Hello!"}],
)
print(message.content)
```

Substitute your own resource name for `example-resource`. A direct HTTP request carries the token in the header `Authorization: Bearer {TOKEN}`.

**Step 3: read the response.** The body has the standard Claude API format, `usage` object included. The HTTP headers add `request-id` and `apim-request-id`, the second of which comes from Azure API Management. If you contact support about a call, give both values so that it can be traced on the Anthropic side and the Azure side.